**Reco MCP server: two ways to connect**

Reco's MCP (Model Context Protocol) server, which links Claude to a Reco tenant, supports two connection methods. The first is OAuth, which mirrors the user's existing Reco permissions. The second is a scoped API key, intended for automated workflows. According to the Reco listing in the Claude marketplace, access under either method never exceeds what that credential is already authorized to see.